**Review comments on a message builder for a Claude chat backend**

The submitted change uses the Anthropic Python SDK and puts an operator instruction at the head of the conversation:

```python
messages = [
    {"role": "system", "content": "Terse mode enabled - keep responses under 40 words."},
] + history + [{"role": "user", "content": user_message}]
```

**Comment 1: position.** A `system` entry inside `messages` is a mid-conversation system message, and the Claude API does not allow one as `messages[0]`. An instruction that applies from the first turn belongs in the top-level `system` parameter of `client.messages.create`, next to `model`, `max_tokens` and `messages`.

**Comment 2: neighbours.** If terse mode switches on later, the entry needs a valid place. What precedes it must be a user message, or an `assistant` message that ends in server-tool use. What comes after it must be an `assistant` turn or nothing at all.

**Comment 3: model.** The feature is model-gated. A model without support answers with a 400 error reading `role 'system' is not supported on this model`, so `MODEL_ID` has to name a model that accepts these messages.

**Suggested rewrite.** Leave the stable prompt in `system` with its cache marker and add the instruction after the newest user turn:

```python
response = client.messages.create(
    model=MODEL_ID,  # must support mid-conversation system messages
    max_tokens=16000,
    system=[{"type": "text", "text": STABLE_SYSTEM, "cache_control": {"type": "ephemeral"}}],
    messages=history + [
        {"role": "user", "content": user_message},
        {"role": "system", "content": "Terse mode enabled - keep responses under 40 words."},
    ],
)
```

Here `STABLE_SYSTEM` is the unchanging system prompt text and `history` is the list of earlier turns. The system entry follows a user message and ends the list, which meets both placement rules.